Files, pictures and audio each get their own tool among those that a Claude marketplace plugin lists for working with Vani. For files the name is `createFile`, for pictures it is `createPicture`, and for audio it is `createAudio`. This trio of file and media tools is part of Vani by Zoho, the plugin that, by its listing's account, lets users build a Vani workspace by describing it to Claude.